To learn how connector usage divides among members, RBAC (role-based access control) groups or product surfaces, a Claude Enterprise organization asks the Claude API's Get Connector Usage endpoint (API key scope `read:analytics`) for rows split by `user_id`, `rbac_group_id` or `product`. Each row then gains the dimension values as extra fields, and paging still follows `next_page`. The parameter is `group_by[]`, which holds up to 100 entries and answers 400 to any other dimension.

```
GET /v1/organizations/analytics/connectors?date=2026-06-10&group_by[]=product
```